**`a Read deny rule covers it`**

This is one of the reasons that Claude Code gives in its `Instruction file not loaded` notice, which reports a memory file that exists but wasn't loaded. It means that a `Read` deny rule matches the file's path, either as written or at the place where a link on that path leads.

```text
Instruction file not loaded (a Read deny rule covers it):
path: .claude/rules/shared.md
```

To get the file loaded, remove the rule or narrow it, then start a new session. An intended restriction can be left alone.